`messages.stream()` is the recommended streaming helper in the Claude API Python SDK. It accumulates state while the response arrives and exposes two things on the stream object: `text_stream`, which yields text chunks, and `get_final_message()`, which returns the accumulated message.

```python
with client.messages.stream(
    model="claude-opus-5-6",
    max_tokens=64000,
    messages=[{"role": "user", "content": "Write a story"}]
) as stream:
    for text in stream.text_stream:
        print(text, end="", flush=True)
    message = stream.get_final_message()
```

One request therefore supplies both the live text and the assembled message.